**The `Read`, `Glob`, `Grep` tool set in the Claude Agent SDK**

`Read`, `Glob` and `Grep` together form the read-only analysis tool set in the Claude Agent SDK. The set restricts an agent only when you pass it as the `tools` option, which limits the agent's built-in tools. Listing the three names in `allowedTools` (`allowed_tools` in Python) has a different effect: it pre-approves them, and the agent can still call other tools, subject to your permission mode.